Robotics labs pay an AI infrastructure reseller for raw access to Claude and write their own applications on top. While onboarding one lab, the reseller's admin searches the web form for a setting that records this kind of relationship and finds none.

The setting is `access_type` on the customer's user profile, and the Claude Console can't set it. When a platform onboards a customer who buys API access from it to Enterprise Frontier Safeguards (EFS), it creates that customer's user profile with the Claude API.

The field name depends on the SDK language. Java and PHP call it `accessType`, while C# and Go call it `AccessType`. The reseller's onboarding service creates the profile and marks it as eligible, in two requests or in one, and saves the user profile ID with the lab's record.